**Recognizing what the user said in a session stream**

A client reading a Managed Agents session's event stream (beta, `GET /v1/sessions/{session_id}/events/stream`) finds the user's words in a `content` array. In the sample event, that array holds a block with `"type": "text"` and a `text` string, and the event also shows a `processed_at` timestamp and an `id` starting with `sevt_`. The top-level `type` field, separate from the `type` inside each block, names this event: `"user.message"`.